A writer on Anthropic's go-to-market team has a draft that names a person, makes a bold claim about results, and cites a percentage. She is unsure which of these could worry a lawyer and which to fix first.

The Marketing Material Self-Review Tool, which Anthropic's legal team built on Claude, covers issues of this kind. According to Anthropic, it flags problems like publicity rights concerns, overstated claims, and statistical accuracy problems. Every flagged issue receives a risk label of low, medium, or high, which gives the writer an order for her edits. The tool also suggests fixes.

All of this happens before she submits a formal review ticket to Legal. She pastes the draft into the tool's Claude Project, reads the flags and proposed fixes, revises, and then files the ticket.